Ingrid maintains a sync job that copies a Plugin's release history into her company's warehouse. She tried counting upward with page numbers, then noticed the response carries an opaque-looking string such as `page_MjAyNi0wOS0xNlQxNDowNTowOVo`.

That string is the way forward. A response from List Plugin Versions, in Anthropic's Plugins API for Claude Enterprise organizations, has two fields: `data`, an array of `BetaPluginVersion` objects, and `next_page`, a string or null. To fetch the next page, Ingrid passes the `next_page` token as the optional `page` query parameter of the following request:

```bash
curl "https://api.anthropic.com/v1/organizations/plugins/$PLUGIN_ID/versions?page=$NEXT_PAGE" \
    -H 'anthropic-version: 2026-10-21' \
    -H "Authorization: Bearer $ANTHROPIC_API_KEY"
```

The `page` value has a maximum length of 2048, which is worth knowing when she sizes the column that stores it. Her code also has to handle a null `next_page`, which supplies no token to send.